**One number for tracking a prompt over time**

Following a prompt's performance over time is easier with a single concrete, objective figure, and the average score across all test cases supplies one. In Python, gather a graded result for each test case and pass the scores to `mean` from the `statistics` module.

```python
from statistics import mean

results = []
for test_case in dataset:
    results.append(run_test_case(test_case))

average_score = mean([result["score"] for result in results])
```

The Claude with Amazon Bedrock course on Claude Academy wraps this logic in `run_eval(dataset)`, with `run_test_case` running and scoring one test case at a time.